The `/product-legal:customize` skill in Anthropic's claude-for-legal repository gives Claude six steps for editing a product counsel profile:

1. Read the config.
2. Show a grouped map of the profile with a one-line summary of each current value.
3. Ask what the user wants to change.
4. Make the change.
5. Write shared-profile changes to `company-profile.md`.
6. Close by saying that the next output will reflect the change and that the command can be run again anytime.